**Questions and Answers: the Zoho Bigin Connector for Claude**

*What is it, and who is it meant for?*

Bigin by Zoho CRM is a connector listed in the Claude marketplace, where the listing offers an "Add to Claude" action. The stated aim is to simplify sales and customer management, and the listing addresses small businesses. CRM is short for customer relationship management.

*Can it follow a deal as the deal progresses?*

The listing says it can help. Tracking deal stages and tracking sales activities are both among the uses it names.

*Does it cover the smaller items that surround a sale?*

Tasks, notes and follow-ups are the three such items named, and the listing says the connector can help manage all of them.

*Can it change sales data?*

Updating sales records is a listed use, paired with keeping pipeline data current. A pipeline is the collection of deals in progress, organized by stage.

*Which tools does the connector expose?*

The listing names four tools, each beginning with the prefix `ZohoMCP_`:

```
ZohoMCP_executeTool
ZohoMCP_getFeatures
ZohoMCP_getSchema
ZohoMCP_listTools
```

*Are any of the tools named after deals, tasks or notes?*

None is. The listing describes sales uses such as deal tracking and follow-up management in its description, and it gives the four tool names in a separate list without assigning particular uses to particular tools.